A `text` block placed after the `tool_result` blocks, inside the same user message, is the non-beta way to send a per-turn reminder in a Claude API tool loop. It applies when `mid-conversation-system-clear-at-2026-08-21` is not in use. Copies from earlier turns are kept so that the history is not edited.

```json
{"role": "user", "content": [
  {"type": "tool_result", ...},
  {"type": "text", "text": "Verify the output before continuing."}
]}
```

On Claude Sonnet 5.5, do not send this block, or the beta's `clear_at` system message, after every tool result; the model can ignore either one.